Nadia is a network engineer at a manufacturing company. She has been asked to put the tunnels to her team's tool servers, along with their certificates, into the Terraform project for the company's Anthropic setup. She holds a workspace key and wants to check that it is the right kind of access.

In the Anthropic Terraform provider, MCP tunnels and their certificates have their own requirement: a federation profile with the `workspace:manage_tunnels` scope or the `org:admin` scope. Either scope works, but the credential listed is a federation profile, meaning a profile that uses workload identity federation.

This differs from Claude Managed Agents resources, which take an API key or profile for the workspace. Nadia's key fits those, so for the tunnels she sets up a federation profile with `workspace:manage_tunnels` and names it with `profile` in the `provider "anthropic"` block.